**Q: Finance wants API spend broken down by Claude Code plugin. Where in OpenTelemetry do I get that?**

Use the cost counter. Claude Code sets `plugin.name` and `marketplace.name` on it when the active skill or subagent belongs to a plugin, which lets an administrator attribute spend to that plugin.

Name redaction limits this for plugins that are neither built in nor from official-tier marketplaces. For those, the counter's `plugin.name` is either `third-party` or the real name by default, and becomes the real name once `OTEL_LOG_TOOL_DETAILS=1` is set on the exporting machines. Their `marketplace.name` is absent with or without that variable, so group those plugins by `plugin.name`.